"Does Foundry support it?" is the question on a ticket for a podcast-scripting tool that wants Claude to recap long brainstorming sessions between episodes. The writers like Claude Opus 4.7, and the company's account is Microsoft Foundry (hosted on Azure).

The answer depends on the hosting. On-demand compaction, the Messages API beta that swaps earlier messages for a signed summary block, covers fewer models on the Azure-hosted variant than on Microsoft Foundry (hosted on Anthropic). Azure hosting lists no Claude Fable model and no Claude Mythos model. It also leaves out Claude Opus 5.6, Claude Opus 4.7, Claude Opus 4.6 and Claude Sonnet 4.6, all of which the Anthropic-hosted list includes.

The team can switch to a model on the Azure-hosted list, such as Claude Opus 4.8 or Claude Opus 5.5, or keep Claude Opus 4.7 on Foundry hosted on Anthropic. Either route needs the `compact-2026-09-04` beta header.